The dcf-model skill in Anthropic's financial-services repository, following the xlsx skill, makes cell comments mandatory for every hardcoded value in an Excel discounted cash flow (DCF) model. Each comment records where the value came from, in this format:

```
Source: [System/Document], [Date], [Reference], [URL if applicable]
```

Timing is marked as critical: Claude is to add each comment as the cell is created and not defer the work to the end of the build.